**Worked example: checking three tools before a directory submission**

Suppose a remote MCP app has three tools: one that searches an external service, one that writes a record, and one that fetches geometry for the app's map widget. The directory checklist in the `build-mcp-app` skill (part of the `mcp-server-dev` plugin in anthropics/claude-plugins-official) sets rules that these tools must meet before the app goes to the Claude connector directory.

*Names.* All three names have to be at most 64 characters long and written in snake case (words joined by underscores) or kebab case (words joined by hyphens).

*Annotations.* Annotations are fields that describe a tool. Every tool sets `annotations.title`, so all three need one, and each then adds the hints that are relevant to it.

The search tool falls under the rule for fetch and search tools, and it also reaches an external system, so it carries two hints:

```
readOnlyHint: true
openWorldHint: true
```

The tool that writes a record takes the hints the checklist assigns to writes, `destructiveHint` / `idempotentHint`. If the record lives in an external system, `openWorldHint: true` applies as well.

*Visibility.* The geometry fetcher is a helper tool, used only by the widget. For widget-only tools such as geometry or image fetchers, the checklist requires this setting:

```
_meta.ui.visibility: ["app"]
```

With it in place, the helper does not appear in Claude's tool list. Being a fetch tool, it also sets `readOnlyHint: true` alongside its title.